Error message compatibility in the Claude API's OpenAI SDK compatibility layer covers format but not wording. The layer, which lets an official OpenAI SDK call Claude models, returns errors in formats consistent with the OpenAI API. The detailed messages inside those errors are not equivalent to OpenAI's. For that reason, the message text should be used for only two purposes: logging and debugging.